**Copies change with the session, ID references don't**

Take this list from a Claude Managed Agents (beta) definition of type `multiagent_20261001` (unavailable on Amazon Bedrock):

```json
{ "predefined_agents": ["agent_01J8XkN5uT3vHpLqRfWdY2", { "type": "self" }] }
```

Now create a session that adjusts the agent's configuration. The adjustment reaches the session's agent and the copies that the second entry permits. The first entry names a separate agent by ID, and that agent runs untouched by the change. Session-level adjustments of this kind are called agent configuration overrides.